A high school student training for a national contest finished a practice problem in two minutes, then learned that she had answered a different question from the one the setters meant. She wants a habit that prevents a repeat.

The math-olympiad plugin, a competition math solver in anthropics/claude-plugins-official, describes one in its `verifier_patterns.md` reference as Pattern 60, "Easiest-interpretation trap". The check comes before any solving: write down 2–3 readings of the problem statement, and flag whichever one makes the problem trivial.

The reason given is that olympiad problems often *plant* an easy misreading. A solver who takes the easiest grammatically valid reading ends up with an answer to something other than the intended problem. With the readings listed side by side, the student can solve the hard one and keep the easy one as a remark.